# Four misreadings of `defer_loading` in the Claude API

The `defer_loading` flag works with the tool search tool, which lets Claude 4.5 and later models find tools on demand. Its name invites several wrong assumptions.

**"Deferred tools can be left out of the request."**
They cannot. The flag decides what enters Claude's context window, while the request stays complete. The `tools` array carries the full definition of every tool on every call, since the search runs on the server against those definitions and the results are expanded from them.

**"A discovered tool gets added to the system prompt."**
The Claude API keeps deferred tools out of the system-prompt prefix. Discovery takes a different path: the API appends a `tool_reference` block inline in the conversation and then expands it into the complete definition before the content is passed to Claude. Such a block is a small pointer:

```json
{ "type": "tool_reference", "tool_name": "get_weather" }
```

**"My code has to look up the reference and send the schema back."**
Expansion is automatic and is never performed by the developer. The developer's one obligation is that the matching definition, here the one for `get_weather`, is present in the `tools` parameter.

**"Combining deferral with strict mode forces a grammar rebuild."**
On Claude 5.5 and earlier models it does not. The grammar that strict mode uses comes from the full list of tools, deferred ones included, so pairing `defer_loading` with strict mode does not make the API recompile it. This statement is scoped to Claude 5.5 and earlier models.